The "Share" button in Claude lets a member of a Team or Enterprise organization share a skill, which is a package of specialized knowledge and workflows for Claude. The button appears only when at least one of two organization toggles is enabled: Skill sharing, or sharing with groups (Enterprise plans only). An organization owner enables these toggles in Organization settings > Skills. Organizations that use custom roles add a further requirement: the member's role needs the Share skills with groups capability.